**When the tenant's switch for usage keys is off**

Switching off the **Tenant usage keys** setting in Claude for Government refuses Analytics API requests from tenant usage keys (beta) without revoking the keys themselves. A tenant administrator restores access on the **Settings > Config** page of the tenant admin portal: under **Admin Console**, expand **Tenant usage keys**, turn the switch on, then click **Save changes**. An administrator who can't find the setting should ask their Anthropic representative. While it stays off, requests fail with status 400 and the code `tenant_usage_keys_disabled`.